When a design system made at claude.ai/design fails to show up in Claude's + menu, look for it in Settings > Design systems. An unmigrated one is listed there with a Standalone tag. A person who then can't find where the migration begins has two causes to check. First, someone else in the organization may already have completed it, so review that same Settings page for what arrived. Second, the organization may have design systems switched off, and enabling them under Organization settings > Artifacts is an owner's job. Claude offers design systems as a beta on Pro, Max, Ultra, Team and Enterprise.